Omar used to open four terminals, divide his target numbers by four in his head, and sign in to his OAuth-protected ticketing MCP server before each test. He wants to know what to type when the MCP Inspector CLI spreads the run over processes for him.

With `--load-workers <n>`, he gives the totals. The CLI connects once, so any sign-in happens before a worker starts. It then re-runs its own command as `n` child processes, which connect with stored credentials only.

Three settings are divided evenly among the workers: `--load-concurrency`, `--load-requests` and `--load-rate`. All other settings, such as the duration, warm-up, scenario and argument rows, apply to every worker as given. With `--load-concurrency 400 --load-rate 4000 --load-duration 60 --load-workers 4`, each worker handles 100 calls in flight at 1000 calls per second, and each runs for the full 60 seconds. The server must use HTTP or SSE.